**Two appends per round: keeping a Claude tool conversation going**

Each time Claude asks for a tool, the conversation history grows by two messages in a fixed order. First comes the assistant message holding `response.content`, then a user message holding the tool results. Repeating this until `stop_reason` is something other than `tool_use` gives the manual tool use loop of the Claude Messages API, which cannot handle async tools. In this Anthropic Python SDK version, `execute_tools` is written by the developer.

```python
while True:
    response = client.messages.create(
        model="claude-opus-5-6",
        max_tokens=1024,
        messages=messages,
        tools=tools,
    )
    if response.stop_reason != "tool_use":
        break  # final response
    tool_results = execute_tools(response.content)
    messages.append({"role": "assistant", "content": response.content})
    messages.append({"role": "user", "content": tool_results})
```